PNG and JPEG are the baseline for any Model Context Protocol (MCP) client that renders icons under schema version 2026-07-28: support for `image/png`, `image/jpeg` and `image/jpg` is a MUST. WebP (`image/webp`) and SVG (`image/svg+xml`) are at the SHOULD level, and SVG scales but needs security precautions. These rules apply to the sized icons that a resource link can offer for display in a user interface, through the optional `icons` field that `ResourceLink` inherits from `Resource`.

```ts
icons?: Icon[];
```